Grace recruits nurses for a staffing agency and needs a job posting in the agency's voice. She wonders how much detail to include in her request and what Claude will pay attention to before it starts writing.

In Tribe AI's Brand Voice plugin for Claude Cowork, the `/brand-voice:enforce-voice` command has Claude follow the instructions of the brand-voice-enforcement skill once guidelines are loaded. The first of those steps is to analyze the content request along four lines: its type, its audience, its key messages and its requirements.

Grace can cover all four in a single request:

```
/brand-voice:enforce-voice job posting for experienced nurses, stress flexible shifts, under 200 words
```

Here the type is a job posting, the audience is experienced nurses, the key message is flexible shifts, and the requirement is the word limit.